Lead-agent continuation, meaning a Claude Fable 5.1 lead agent carrying on while the subagents it delegated to are still running, affects one of four measures on coding tasks. Average completion time goes down. Output quality, token usage, and cost remain about where they were. The reduction is an average, because the model still often waits, and the savings come from runs in which it does other work.